# Worked example: what an LLM gateway receives after a Claude Desktop update

An administrator runs Claude Desktop through an LLM gateway and updates a device from an earlier version to 19.28495.1. **Server-side Auto mode checks** is on. The device's user works only in **Manual** mode, and the administrator wants to predict which sessions will begin asking the model provider behind the gateway for its safety review.

**Before the update.** Shell commands in the user's Claude tab sessions in **Manual** mode ran with no review and, by default, no approval prompt.

**After the update**, the administrator goes through the user's sessions one by one:

1. *A session in the Claude tab in Manual mode.* It now asks the provider for the review, which Auto mode sessions also do.
2. *A scheduled task in the Claude tab in Manual mode.* Its runs ask for the review as well.
3. *A chat in Manual mode with advanced file analysis turned on.* This one is included too.
4. *A Code session in Manual mode.* It doesn't ask for a review of shell commands.

**What arrives at the gateway.** For cases 1 through 3, the session asks for the review in its normal requests. Every request of such a session carries the parts that an Auto mode request carries, including the same details of the session.

**Result.** Although this user never selects Auto mode, the gateway now sees Auto mode-style requests from three of the four session types. Only the Code session stays out of the shell command review.